The errors from the Claude API restrictions on limited sandboxes don't all arrive at once: some reach sandboxes in stages. In Claude Managed Agents (beta), this means that a Claude API call which works today from a cloud sandbox with `limited` networking might still be one that needs to move out of the sandbox. Check the call against the restricted calls rather than relying on its current result.